**Budgeting a coding agent that runs at top effort levels**

Anyone estimating session costs for an agentic coding product should account for subagents, which can be responsible for a large portion of the total. One source of them is self-review: at higher effort levels such as `xhigh` and `max`, Anthropic saw a model launch subagents to check the work it had done. That model was Claude Fable 5.2, and Claude Fable 5.1 didn't do it when given identical tasks.